**Q: I'm writing a Claude Code mod that gets a handle from `$.session.authorize()`. I believed the handle stops working once the user's claude.ai sign-in refreshes. Do I still have to plan for that?**

Not on Claude Code 2.1.333 or later. Version 2.1.333, released November 30, 2026, improved `$.session.authorize()` in mods so that a handle for a saved claude.ai sign-in keeps working after the sign-in refreshes. A refresh alone is therefore no reason for your mod to replace the handle.

Keep the scope in mind. The improvement was stated for handles tied to a saved claude.ai sign-in and for the refresh of that sign-in. If people may run your mod on releases before 2.1.333, don't count on this behavior there.